An entry in `model_id_overrides` is still needed when your cloud account identifies a model by its Claude API ID. This applies to a self-hosted Claude Managed Agents server with `inference.provider` set to `vertex` (Claude Models on Google Cloud (Google managed)) or `foundry` (Microsoft Foundry), for a model newer than the server's release. Write the entry so that the Claude API ID maps to that same ID, then restart your servers.